**"Concise is Key"**

"Concise is Key" is one of the core principles of the skill-creator skill in Anthropic's financial-services repository. It states that "The context window is a public good." The reason given is that a skill never has the context window to itself. The same space must hold everything else Claude needs, namely the system prompt, the conversation history, the metadata of other skills, and the actual user request.